Walter, a retired surveyor, keeps two widgets that Claude for iOS made for him in chats: a reading list and a garden watering log. Each spring he removes one from his iPhone Home Screen and adds the other from scratch.

That swap isn't needed. He can touch and hold the widget already in place, tap "Edit Widget," and choose the other one. To resize it, he touches and holds it and taps a size.

Walter also keeps his phone's text size above the default. Custom Claude widgets respond to that: the text gets larger where it has room. If he moves up to the accessibility text sizes, a large widget shows less content in larger text, so fewer books may appear at once. These custom widgets are in beta on the Pro, Max, and Ultra plans.